Approving, signing, editing and deleting contracts are four actions that Claude's connector to one legal platform never takes, according to that platform's own Claude marketplace listing. Each tool call is also made under the identity of the user who is signed in. The platform is Chamelio, and these terms apply to the Chamelio connector.